Authentication and interaction are the first two reachability axes in the Default Attack Surface Reduction stage of Anthropic's Claude Security plugin. The authentication axis asks whether an unauthenticated attacker can reach the code. Much code is meant to be reachable pre-authentication, so the goal is to find cases where that was unintentional and move them post-authentication where that is the developer's intention. The interaction axis, running from 0-click to 1-click, asks whether reaching the code requires any action by the victim.